**I built a Claude agent and I'm struggling to write evaluations for it. Am I doing something wrong?**

Not necessarily, since this difficulty is a known downside of the pattern. Agents are more challenging to instrument, test, and evaluate than workflows. In an agent, Claude is given a set of basic tools and formulates its own plan, so you often don't know what series of steps it will execute.

Compare that with a workflow, a predefined series of calls to Claude. There you know each exact step, which makes evaluation and testing far easier. It's worth asking whether your task truly requires an agent. If you can picture the flow of steps ahead of time, a workflow is the recommended pattern and will be simpler to test.